**Q: Brand new to Claude Desktop through Claude for Government. Connector, plugin, skill: are these three words for the same thing?**

No, each one does a different job.

- A **connector** lets Claude reach another service. Microsoft 365 is an example, if your organization has set it up.
- A **skill** teaches Claude one task your way. You set it up once and reuse it afterward.
- A **plugin** is a package of skills and commands.

Put another way, reaching an outside service calls for a connector, teaching Claude how you do a particular task calls for a skill, and skills and commands bundled together arrive as a plugin. All three are found under **Plugins** in the Claude Desktop sidebar, which earlier versions call Customize.